Claude Sonnet 5.5 and Claude Opus 5.5 were observed on the Claude API on 2026-12-16 with a fixed prompt or tool set for each model and `prefix_mismatch_behavior` in `"error"` mode. Moving from Sonnet 5.5 to Opus 5.5 returned a 400 on the switch. Going from Opus 5.5 to Sonnet 5.5 and back returned a 400 on the return. Sonnet 5.5's thinking block was the failing one in both runs. In `"drop_block"` mode, only the other model's blocks are dropped.